A candle seller with a Canva Teams account wonders how much of the design work she will still do by hand, and whether her own saved layouts will be used.

Stage 2 of the canva-creator skill's worked example, in Anthropic's small-business plugin, shows the Canva Pro/Teams path. Claude first lists matching templates from the owner's Canva library. For the sample boutique it finds three square-post templates and asks which to use for the feed posts, and the owner picks "Boutique Square - Cream". Claude then creates design shells, which are designs awaiting their content, and provides links to them. The owner fills in the product photos and text in Canva and returns the design IDs. Claude exports PNG previews for the owner's approval, and the example moves on when she says, "These look great. Go ahead." On this path, placing photos and text remains the seller's task.